**Questions about issuers in managed-authorization compliance activities**

The Compliance API feed (`GET /v1/compliance/activities`) has two activities about enterprise managed authorization (auto-connect) for MCP servers that mention issuers. In `mcp_server_managed_auth_issuer_registered`, an administrator asks an authorization server to trust an identity issuer. In `mcp_server_managed_auth_token_exchanged`, a user attempts to obtain an access token.

**Who issues the identity assertions?**
Both activities answer this in `managed_auth_mode`. The value "claude" means Claude-issued auth, where Claude issues them. The value "sso" means IdP-managed auth, where the organization's identity provider does.

**Which issuer was the authorization server asked to trust?**
The registration activity states it in `identity_assertion_issuer`. In "claude" mode it is Claude's issuer for the organization, and in "sso" mode it is the issuer of the organization's identity provider. A "success" outcome always includes the field. Other outcomes include it only when the request may have reached the authorization server.

**Is `authorization_server_issuer` the same thing?**
No. That optional field is on the token exchange activity and identifies the authorization server the exchange was attempted against. Beside it, the optional `assertion_jti` holds the JWT ID of the presented identity assertion, when one was issued, for cross-reference with identity provider or authorization server logs.

**Why was a registration refused?**
Check `result_code`. "issuer_in_use" means the authorization server reported the issuer as already registered, and "access_denied" means it refused the request as not permitted. Both are error codes the server returned. Any other refusal is "authorization_server_rejected". An accepted registration has `result_code` "success".

**What if `result_code` holds an unfamiliar value?**
Values may be added over time. Treat an unrecognized code according to the activity's `outcome`.